**Q: I wanted two credentials for the same API on one Claude Tag Bundle, so I gave them different names. The second call came back 409. Aren't different names enough?**

They aren't, because the conflict is decided by where the credential is sent. The Create Bundle Credential endpoint of the beta Claude Tag API (`POST /v1/organizations/claude_tag/bundles/{bundle_id}/credentials`) returns HTTP 409 with `credential_already_exists` in `error.details.error_code` when another credential of the same Bundle has the same `allowed_hosts` and the same `path_prefixes`. The first field lists the hosts that receive the secret, and the second lists the starts of the paths that receive it. A different `display_name` changes neither. Note also that a create request can be sent again after a timeout or a 5xx, and it returns 409 if the credential was stored.